Because a browser treats `\` as `/` in a web URL, Anthropic's sample URL check for Claude's beta browser toolset replaces backslashes before parsing. Schemeless input gets `https://`, and `about:blank` passes immediately. Anything else must parse, use `http` or `https`, and have a host that matches an allowed name exactly or ends with a dot plus that name. Meant as an illustration and not for production, the TypeScript helper for the `navigate` URL policy is `isAllowed`.

```typescript
const ALLOWED_HOSTS = ["example.com", "iana.org"];
const SCHEME_PREFIX = /^[a-z][a-z0-9+.-]*:/i;

function isAllowed(url: string): boolean {
  if (url.toLowerCase() === "about:blank") {
    return true;
  }
  const withScheme = SCHEME_PREFIX.test(url) ? url : `https://${url}`;
  const parsed = URL.parse(withScheme.replaceAll("\\", "/"));
  const host = parsed?.hostname ?? "";
  const listed = ALLOWED_HOSTS.some((name) => host === name || host.endsWith(`.${name}`));
  return (parsed?.protocol === "http:" || parsed?.protocol === "https:") && listed;
}
```